Choosing where to send a support request comes down to one question: is the trouble with the account, access, or bill, or is it with Claude? That two-way split applies to Claude Models on Google Cloud (Anthropic managed), the offering in which Anthropic operates the Claude API and customers call it through their Google Cloud projects. A request of the first kind belongs with Google Cloud Support, and one of the second kind belongs with Anthropic Support.